**Q: I've got about 40 engineers to add to our Claude Console organization. Do I really have to invite them one by one?**

One round will cover them. The invite text box in the Claude Console accepts up to 50 email addresses, so a list of 40 fits. Separate the addresses with commas or put each on a new line. Either of these works:

```
ana@example.com, ben@example.com, chen@example.com
```

```
ana@example.com
ben@example.com
chen@example.com
```

To reach the text box, log in as an organization Admin (only Admins can manage invitations), go to platform.claude.com/settings/members, and click "+ Invite" in the upper right corner. After entering the addresses, select the role for the new users and click "Send Invites."